# Design note: handling "claude" and "sso" modes in an MCP activity dashboard

**Context.** Our dashboard reads MCP enterprise managed authorization (auto-connect) activities from the Claude Compliance API, GET `/v1/compliance/activities`. Several fields mean something only in one mode, so views branch on `managed_auth_mode`.

**The modes.** On `mcp_server_managed_auth_updated`, `managed_auth_mode` names the issuer of the identity assertion presented on members' behalf: Claude for "claude" (Claude-issued auth), the organization's identity provider for "sso" (IdP-managed auth). It is present whether managed authorization is enabled or disabled, and is null once a server has no such settings.

**Decision 1: hide two columns outside "claude" mode.** Both are always null in other modes.

- `authorization_server_issuer` identifies the authorization server that an administrator confirmed, the only one to which assertions for the server are issued. In "claude" mode, null means that none is confirmed, as happens after the server's URL changes until an administrator confirms again.
- `partner_tenant_id` is the organization's tenant ID at the connected service, entered by an administrator in the Tenant ID field. It travels in the assertions so that the service can route them to the right tenant, and is null when unset.

**Decision 2: group the audience codes under Claude-issued auth.** On `mcp_server_managed_auth_token_exchanged`, refused assertions can carry these `error_subtype` values: "audience_not_pinned" (no authorization server confirmed, for example after a URL change), "audience_changed" (the issuer identifier no longer matches the confirmed one), "audience_invalid" (Claude issues no assertions for that identifier, for example when it is not a plain https URL on a public host name) and "audience_anthropic_host" (the identifier is on an Anthropic-controlled host).

**Decision 3: show "connector_on_tunnel" in both modes.** This code says that managed authorization is unavailable at the server's URL, for example behind an MCP tunnel, and it can occur with IdP-managed auth too.